How does a Claude API client guard against a non-streaming call that would take too long? When the client is the Anthropic SDK, a validation is built in. It confirms that non-streaming Messages API requests aren't expected to exceed a timeout of 10 minutes. A developer who needs a longer job can stream it and let the SDK consume the stream and return the complete `Message` object, or can use the Message Batches API.